Nadia generated an MCP server from a spreadsheet of warehouse fields. Eleven tools work in Claude Code, but the twelfth, which has a parameter called `ship date`, is absent.

As it loads a server's tools, Claude Code checks each input schema against two rules that the Claude API enforces, and excludes any tool that breaks either one:

- Top-level property names must be 1 to 64 characters long and contain only ASCII letters, digits, `_`, `.`, and `-`.
- The schema must be valid against the JSON Schema draft 2020-12 meta-schema, a check skipped for schemas that declare another dialect.

The space in `ship date` breaks the first rule, so renaming it `ship_date` fixes it. The server's other tools are unaffected. One exception applies: when feature flag fetching is on but the flags haven't arrived, the tool isn't excluded.